A generic Python wrapper in a genealogy app calls `create` on whichever resource it is handed. It has worked for agents, sessions and vaults, and it fails when the developer tries to attach something to a family-history research session.

The wrapper's assumption doesn't hold there. In Claude Managed Agents (beta), items attached to a session are session resources, and the method that attaches one is `add`, not `create`. Python and TypeScript offer:

```
client.beta.sessions.resources.add
client.beta.sessions.resources.retrieve
client.beta.sessions.resources.update
client.beta.sessions.resources.list
client.beta.sessions.resources.delete
```

Go follows the same pattern under `client.Beta.Sessions.Resources` with `Add`, `Get`, `Update`, `List` and `Delete`, so a Go port would call `Add` where other resources use `New`. The wrapper needs a second special case for cleanup. Sessions themselves support both `delete` and `archive`, while session resources can only be deleted.